Argo CD changes a few parts of the Helm steps for removing one install of a Claude Enterprise MCP tunnel. Turn off automated sync before anything is stopped. Scale down and wait as on Helm, but without `helm uninstall` and the `&&` before it. When the pods are gone, delete the install's Application. Renewal pods may stay afterwards. For an object that stays, remove its `argocd.argoproj.io/hook-finalizer` finalizer, for example with `kubectl edit`.